**What is the DoubleVerify plugin in the Claude marketplace supposed to do?**

Its listing in the Claude marketplace describes it as "the single plugin for all DoubleVerify agentic capabilities." According to that description, the plugin connects you to campaign performance data, insights, recommendations and workflows from DoubleVerify, which the listing abbreviates as DV. The entry carries a Beta label, so that status applies to the plugin as listed. These descriptions are the listing's own claims about the plugin. The marketplace page for the DoubleVerify plugin has an "Add to Claude" button for adding it.